`MaxIdle: anthropic.Ptr(time.Duration(0))` turns off the idle timeout of the session tool runner, the Go SDK helper that runs allowed custom tool calls for Claude Managed Agents. The setting belongs in `anthropic.SessionToolRunnerOptions`, and the zero duration is wrapped in `anthropic.Ptr`. A runner configured this way still stops when the event-following function that shares its cancellable context returns.

```go
anthropic.SessionToolRunnerOptions{
    Tools:   []anthropic.BetaTool{runTests},
    MaxIdle: anthropic.Ptr(time.Duration(0)), // no idle timeout
}
```